**Q: I'm new to Claude Cowork and have no idea what people actually do with it. Is there a list of typical jobs somewhere?**

Anthropic's Claude Cowork product guide has a chapter titled "Popular use cases," which presents what it describes as seven of the most common ways knowledge workers use Claude Cowork. They range from research synthesis and meeting prep to inbox triage and catching up after time away. Every use case is laid out the same way: the situation, what to ask Cowork, what you'll get back, and tips for better results. The examples feature specific roles, such as a chief of staff or a finance analyst, but the guide says those named roles are illustrative and that the patterns generalize across a wide range of work.